**Limits, transport, and OAuth for MCP servers on a tunnel**

The limits for MCP servers are one of three conditions that a server must meet to be used with a Claude Enterprise MCP tunnel. Besides fitting within those limits, the server has to use the Streamable HTTP transport, and it has to require OAuth. All three are prerequisites of the setup, so check each server against them before deploying the tunnel stack.